# Reading the marker lines of the scheduled repository reviewer

The Claude Cookbook's scheduled repository reviewer, written in Python on the Claude Agent SDK, prints greppable lines so that a log shows how each cycle ended. The names below come from the notebook.

**`RESUME-LINK`** follows a resumed review and carries three proofs of continuity:

- `same_session` is true when both runs report one session id.
- `prior_review_id_echoed` is true when the reply's `previous_review_id` equals the id given to the first review.
- `recalled_findings` is a fraction such as `2/2`, counting run 1's finding ids that the follow-up returned.

**`RESUME-LINK-BROKEN`** is added when the session ids disagree, when the earlier review id was not echoed, or when the first run reported findings and the follow-up recalled none. It does not signal a crash. The run finished, and its closing line still prints.

**`REVIEW-CYCLE-COMPLETE`** is that closing line, for example `REVIEW-CYCLE-COMPLETE runs=2 verdicts=concerns,concerns`.

**`REVIEW-CYCLE-INCOMPLETE`** has two origins. One is a `ResultError`, the exception that the SDK raises for a terminal error result. The recipe provokes it by capping a full review at `max_turns=1`, which yields `subtype=error_max_turns reason=max_turns`, shows the cost that the failed run spent, and leaves no completion line. The other origin is a returned outcome that is unusable: its subtype is not "success", its `session_id` is None, or its structured payload is empty. In that case the line shows only the stage and subtype, and the notebook raises a `RuntimeError`.

**In a scheduled log**, the prefix changes. The companion script `scheduled_review.py` uses `REVIEW-RUN` wherever the notebook uses `REVIEW-CYCLE`, so alerts on scheduled output must match `REVIEW-RUN`. The notebook's markers never show up there.